Writing an on-call runbook for a laundromat chain's customer-texting bot, a developer bookmarks the Bedrock Console under "manage Claude here." The bot, however, sends its requests to `aws-external-anthropic.{region}.api.aws`.

That hostname identifies Claude Platform on AWS, whose console is the Claude Console at `platform.claude.com`. Access to it goes through the AWS Console, so the runbook should tell the on-call engineer to start in the AWS Console and continue from there into the Claude Console.

The Bedrock Console serves a different product. Both Amazon Bedrock offerings use it: `bedrock-mantle`, reached at `bedrock-mantle.{region}.api.aws`, and `bedrock-runtime`, reached at `bedrock-runtime.{region}.amazonaws.com`. A short rule fits in the runbook: a hostname starting with `aws-external-anthropic` means the Claude Console, and one starting with `bedrock-` means the Bedrock Console.